Preserved thinking on Claude Fable 5.1 (`claude-fable-5-1`) means that editing earlier turns invalidates thinking blocks, and such edited history might or might not get a 400. On Amazon Bedrock and Vertex, the 400 applies to accounts and projects that first used Claude there on or after August 31, 2026; earlier ones might or might not receive it. Enforcement scope is decided per model. The opt-in controls are a beta on the Claude API, Claude Platform on AWS, Bedrock and Vertex, and Foundry is unconfirmed.